**Questions and answers: the message pair behind MCP argument completion**

*Which side starts a completion exchange in the Model Context Protocol (MCP)?*
The client does. It sends a request with the method `completion/complete` to the server, asking for completion options for an argument.

*What is that request called in schema version 2026-07-28, and what must it contain?*
Its type is `CompleteRequest`. Nothing at the top level is optional: it needs `jsonrpc: "2.0"`, an `id` typed as `RequestId`, `method: "completion/complete"`, and `params` typed as `CompleteRequestParams`.

*What comes back on success?*
The server returns a `CompleteResultResponse`. It too requires `jsonrpc: "2.0"` and a `RequestId` in `id`. In place of `method` and `params` it has a required `result`.

*Are `CompleteResultResponse` and `CompleteResult` the same thing?*
They are separate types. `CompleteResultResponse` is the whole JSON-RPC message, and `CompleteResult` is the object stored in its `result` field.

*What does a full response look like?*
This one returns the single suggestion `flask`:

```json
{
  "jsonrpc": "2.0",
  "id": "completion-example",
  "result": {
    "resultType": "complete",
    "completion": {
      "values": ["flask"],
      "total": 1,
      "hasMore": false
    }
  }
}
```

*Where are the suggestions found?*
They are two levels below `result`, in the `values` array of the `completion` object. That array must not exceed 100 items. The optional `total` and `hasMore` fields beside it describe how many options exist and whether any were left out of this response.

*Is `resultType` needed?*
Servers implementing version 2026-07-28 must include it. A client that receives a result without it from a server on an earlier protocol version must treat the absent field as `"complete"`.